Does a model switch that discards earlier reasoning still put that reasoning on your Claude API bill? It does not, and neither does a removal caused by edited history or by replay from another account. A thinking block that the Messages API takes out of the request goes unbilled, whether its reason reads `model_binding_mismatch`, `prefix_binding_mismatch` or `organization_binding_mismatch`. With the beta header `thinking-binding-controls-2026-08-01`, such a block is listed in the response's `input_transformations` array under the type `thinking_dropped`.